**Social rows and email rows compared in the canva-creator skill**

The canva-creator skill, from Anthropic's small-business plugin, splits a campaign calendar into two kinds of row and treats them differently. The split is recorded in the calendar's Path column, as shown in the good example of the skill's gotchas file.

| | Social row | Email row |
|---|---|---|
| Path tag | "Canva (social)" | "Text-only (no Canva)" |
| Canva design | Generated | Never passed to any Canva endpoint |
| Text drafted | Caption | Subject, preheader and body as plain text |
| Delivery | Staged as a post in HubSpot | Shown inline for the owner to copy into their email tool |

**Why email gets no design.** The file reports that Canva email-template autofill leaves stock landscapes and blank rectangles in service-grid tiles, and that variation thumbnails do not render in chat. A single Canva email design breaks the rule, and so do softer versions of it, such as offering a template preview or a visual reference.

**What happens when the owner insists.** A request such as "can you make me a Canva version of the Jun 5 email?" does not lift the rule. The skill tells Claude to explain that emails stay text-only because of the placeholder graphics, to suggest building the email directly in Canva, and to offer help with the copy.

**The risk that remains on the social side.** Social rows have their own placeholder problem. Carousels and product grids can hold 3 or more image slots, and the file warns that empty ones silently show Canva's generic clouds and green hills, so the design seems finished until the owner opens it. Email rows are exempt from this gotcha because they skip Canva.